**We switched a few people from User to "Custom" in our Claude Enterprise org and they lost web search, even though it's on for the whole company. Bug?**

That's expected behavior. Members who hold the built-in User role pick up the capabilities your organization has enabled automatically. Members whose role is set to "Custom" don't inherit anything that way.

For a "Custom" member, each capability has to be granted explicitly by a custom role, and that role has to be assigned to a group the member belongs to. Having web search enabled at the organization level is necessary, but it isn't enough by itself. To fix your case, grant web search in a custom role and make sure that role is assigned to one of the affected members' groups. Do the same for every other capability they need.